Three developers at an online furniture shop each use a different coding agent. Last month a checkout bug reached customers, and their manager now wants one consistent check on every proposed change, whichever agent produced it.

CodeRabbit, a code review platform powered by Claude, runs AI code review on every pull request (PR), the proposal to merge a change into the shared code. The review is agent-agnostic, meaning that it is not tied to one particular coding agent, which fits a shop with three in use. Its goal is to catch critical bugs before production. CodeRabbit's Claude Marketplace listing goes further and claims that this is the "most thorough" such review, "catching critical issues that others miss." Those comparative statements are the listing's own claims about the product.